From February 5, 2027, signed checkpoints of Anthropic's Access Transparency transparency log (beta) include an additional key hash. You may see it while diagnosing a signature failure, because the `axt-verify` verifier prints the hash of every signature on the served checkpoint. Unless the release you run has that particular key built in, the extra hash is not the reason for the failure. The key behind this hash is the log's ML-DSA-65 key.